**Can I show output before the whole event is finished?**

*Newbie here. I'm streaming a thread from Managed Agents on Amazon Bedrock, and I'd love for my UI to show something while the agent is still writing. Possible?*

It is. Add the optional `event_deltas[]` query parameter to the Stream Session Thread Events request (`GET /anthropic/v1/sessions/{session_id}/threads/{thread_id}/stream`, in the Managed Agents beta). That connection then also receives streaming deltas, called `event_start` and `event_delta`, while an event is being produced and before the event itself arrives.

Treat the deltas as a preview. They are best-effort, so don't rebuild the final text from them. When the final event is produced, it carries the complete content, and that is the version to display and store.